**Q: I asked Claude a few things in Claude Academy yesterday and can't find them in my chat history. Were they deleted instantly? And are they used for training?**

Questions you ask Claude in Claude Academy, and the answers you get, aren't saved to chat history in either Claude Academy or Claude, which is why you can't find them. They also aren't added to memory, and they aren't used to train models.

They aren't deleted instantly, though. Questions and answers are kept for a limited time for safety. Because they won't show up in your history later, copy any answer you want to keep while it's still on screen.